An administrator searching an exported audit log from the Enterprise Admin Console for a newly created API key, or for a save of the Claude Desktop configuration or permission policies, won't find it, because the CSV export leaves such changes out. A record of them is kept elsewhere, and only from the time the Primary Owner enables the **Compliance API** switch, which affects all organizations under the same parent organization. That record is the Activity Feed of the Compliance API.